Bundles in Claude Tag, each a named set of access such as connectors, repositories and credentials, fit four situations. The first is wanting Claude to have the same access in several Slack channels or across a workspace. The second is granting teams their tools from a pipeline. The third is taking back access that was given to a channel or workspace, and the fourth is updating the instructions for a set of tools. The Claude Tag API that manages them is in beta for Claude Enterprise organizations only.